**Does an outcome keep iterating indefinitely if I give no limit?** *I'm wary of a Claude Managed Agents session looping on a goal forever.*

There is a bound either way. A `user.define_outcome` event, which gives a Managed Agents (beta) session a task `description` and a required `rubric`, has a `max_iterations` field that falls back to 3 when omitted. You may set your own number, up to a ceiling of 20. This event asks for 8:

```json
{
  "type": "user.define_outcome",
  "description": "Draft a migration plan for the billing database",
  "rubric": { "type": "text", "content": "Lists each step and a rollback for it." },
  "max_iterations": 8
}
```

If three iterations are too few for the task, state the value explicitly and keep it at 20 or below.